**One method for quotes, bids and vendor offers**

Insurance quotes, contractor bids and software vendor proposals pose a shared problem: several unstructured documents compete for one decision and must be made comparable. Uploading any such set to Claude addresses it, because Claude reads the documents, pulls out the details relevant to the choice, and arranges them in a structured comparison that can be used immediately. This is the same proposal-comparison workflow that Claude Academy illustrates with three payroll providers.